`leie` is the table of OIG exclusions in the fraud-detection skill of Anthropic's anthropics/healthcare repository. Two of the skill's detectors, D3 and D10, are fed by it. The data arrives as a plain CSV (fetch kind `csv`) on a monthly cadence, and the skill's reference guide marks its URL as stable:

```
oig.hhs.gov/exclusions/downloadables/UPDATED.csv
```